**Scripting the verification step for a Cloud Storage bucket**

A setup script for Enterprise Frontier Safeguards (beta) needs some way to learn whether Anthropic accepts the customer-owned Google Cloud Storage bucket it has built. The signal is a `status.type` of `available` on the External Storage, the record that Anthropic keeps for the bucket, and that value appears only if every check succeeds. The Claude Admin API call that starts the checks is `activate`. It carries no request body, so the Python SDK version needs just the `estrg_` ID:

```python
client = anthropic.Anthropic()

storage = client.beta.organization.external_storage.activate(
    "estrg_01SDCCSbTxrXDpWc1phhtcfK"
)

print(f"status: {storage.status.type}")
```